**Q: I log in to Claude Code with my claude.ai account and depend on a plugin from `claude-community`. How do I keep it, and how can I tell the move worked?**

Because `claude-community` is deprecated and its plugins may stop loading, switch to the plugin's copy on claude.ai. Add the plugin to your account at claude.ai/plugins, then start Claude Code again, which downloads it in the background. To confirm the download, run this in your shell:

```
claude plugin list
```

Look for `<plugin>@synced` under `Synced from claude.ai`. The entry can show as not loaded until you disable the community copy, so finish with `claude plugin disable <plugin>@claude-community`. Your next session then loads the claude.ai copy.